Same code, same prompt template, same deployment: a product-description generator for online retailers works for every merchant except one. The developer has confirmed that this merchant's customer tag is well formed and was issued by the company itself. Requests go to Claude on Amazon Bedrock, and a fallback path uses Claude Models on Google Cloud (Google managed).

The tag is a user profile ID, which attributes requests to one end customer, and the profile's standing matters. Both platforms can refuse requests for a user profile that has an open restriction or ban, so switching to the fallback cloud may not help. The developer should check whether this merchant's user profile has one open. One caveat applies if the company creates its profiles in an organization on Claude Platform on AWS: user profiles there don't always report restrictions or bans.